A recipe-scaling app asks Claude to read a cooking blog post and check the user's pantry through the app's own inventory function. The first Claude API response names both calls but holds no page text, and the developer wonders where the article went.

Here Claude called web fetch directly, a server tool that the API runs, in parallel with a client tool that the app's code runs. The API defers the fetch until the app sends its `tool_result` blocks. The next response then opens with the deferred result, a `web_fetch_tool_result` block whose `tool_use_id` equals the `srvtoolu_` id from the earlier response. Claude's newly written content comes after that block, and the response carries a fresh `stop_reason` such as `end_turn`. The article is therefore the first item in the second response's `content`.